Claude Enterprise admins can manage their own IP allowlist, the list of network addresses from which requests to covered services are accepted. They do so in the same self-serve way that organizations do in the Claude Console, and they do not need to go through Anthropic. IP allowlists were in beta when Anthropic announced this on November 5, 2026.